The Granola plugin for Claude has four account-related tools in the list on its Claude Marketplace page:

```
get_account_info
give_feedback
sign_out
switch_workspace
```

They close the tool list, following the tools that deal with meetings, transcripts, folders, notes and summaries. Granola is an AI notepad for meetings, and its plugin lets a user ask Claude about notes, transcripts and meeting context.